**Repository URLs on an agent creation event**

*I thought the agent creation event gave the repo URLs exactly as configured, and all of them. Ours look shortened and the list stops early. What's going on?*

Both effects are part of how the field works. In the Claude API's compliance feed (`GET /v1/compliance/activities`), a `ccr_agent_created` activity records the creation of a Claude Code agent, and its `default_source_urls` array lists the repository URLs that the agent works on by default. Each URL is reduced to scheme, host and path, so credentials and query parameters are never included. The array holds at most 100 entries. When more repositories were granted, the boolean `default_source_urls_truncated` is true, meaning the list was capped and omits some of them. Repositories that could not be safely rendered as a credential-free URL are counted separately in `omitted_source_url_count`.